The `configuration` endpoint of the beta Claude Code Managed Settings API holds two organization-level values: the Claude Code managed settings mode and the RBAC Group order. It accepts two methods.

```
GET  /v1/organizations/claude_code/managed_settings/configuration
POST /v1/organizations/claude_code/managed_settings/configuration
```

`GET` retrieves the mode and the order. `POST` changes the mode, the order, or both, and it does so in one atomic write.